Most sessions in a wedding-seating optimizer ask the stronger model for help once, at the start. A small share, the large multi-venue events, go back for guidance five or six times. The developer is deciding whether one cost-saving switch should be on for everybody.

The switch is the `caching` option of the Claude API advisor tool (`advisor_20260301`, in beta with the header `advisor-tool-2026-03-01`). The tool lets a faster executor model consult a higher-intelligence advisor model in the middle of generation. Enable `caching` only for conversations in which you expect three or more advisor calls.

That rule splits the two session types. Leave `caching` off for ordinary events with one or two consults, and turn it on for the multi-venue jobs. The application can choose per conversation from something it already knows, such as the number of venues.